**The SDK pops up some permission prompt before Claude clicks on my desktop, right? And tools are opt-in?**

Both assumptions are wrong for the beta computer toolset in Anthropic's Python and TypeScript SDKs. The SDK never asks anyone on its own. If you pass a `confirm` callable (your approval function), whatever it approves gets executed. If you pass none, all calls go through, clicks included. Tools aren't opt-in either: each computer tool that your driver class implements is enabled by default. A person enters the loop only when your `confirm` asks one. You can't skip `confirm` on a driver that implements `type`, `key`, or `hold_key`, since the constructor raises a configuration error unless `configs` turns those tools off.